Jonas, a technical writer who codes a little, learns best from working samples. He has three chores: list the clickable things on a page, test an HTML file saved on his disk, and record the messages the browser prints while a test runs.

The webapp-testing skill in Anthropic's anthropics/skills repository, a toolkit for testing local web applications with Playwright, has an `examples/` folder that shows common patterns. It holds three reference scripts, and each matches one of his chores.

`element_discovery.py` covers discovering buttons, links and inputs on a page, which is his listing job. `static_html_automation.py` shows how to use file:// URLs for local HTML, which suits the file on his disk. `console_logging.py` demonstrates capturing console logs during automation, which gets him the browser's messages.